**Why a reload helps one member and not another**

Sometimes reloading makes the notice vanish and colleagues never saw it: the comments had failed to load for that one member. At other times everyone sees it and reloading might change nothing, because one stored comment will not load and an organization's comments are loaded as a group. The page gives no hint of which comment that is. Both situations produce "This attestation may have a comment that couldn't be loaded." on the Security posture page in claude.ai.